**`/gateway-sign-in/callback` in Claude Code**

`/gateway-sign-in/callback` is the address an admin has to register before identity provider sign-in works for an Amazon Bedrock proxy in Claude Code. The feature was added in Claude Code 2.1.336 for Enterprise Admin Console organizations, meaning organizations managed in Anthropic's console of that name. Once the address is registered, a user signs in by running this command inside Claude Code:

```
/login
```